**Q: Getting `AADSTS50001` "resource not found in tenant" when my Azure managed identity requests a token for the Claude API. Cause?**

The audience you requested doesn't exist in your tenant. An audience is the resource that a token is issued for, and Microsoft Entra ID issues a token only when that audience is present as an app registration with a service principal. Managed identity endpoints report the missing audience as `AADSTS50001`, and the Entra token endpoint reports it as `AADSTS500011`.

Create one app registration, with its service principal, to represent the Claude API audience. You don't need one per service, because every workload in the tenant can request tokens for the same registration. Those tokens are then exchanged for Anthropic access tokens through Workload Identity Federation.